The developer of a tabletop role-playing game narrator wants to add a "summarize the story so far" step between chapters. She knows the Claude API can write the summary on the server when her app asks, and she needs the exact names to switch that on.

The feature is compaction on demand, a beta in which the application sends a request and Claude returns a block summarizing the conversation. Two identifiers are involved:

- The beta header is `compact-2026-09-04`.
- The request parameter is `compaction`, and it sits at the top level of the request.

That header belongs to on-demand compaction specifically. The other server-side kind, compaction at a token threshold, has its own beta header. After the chapter's summary comes back, her app places the returned block first in `messages`, where it stands in for the messages it summarizes, and the campaign continues from there.